Luis teaches high school chemistry and handed Claude a long job in the department's Slack channel just before the final bell. He has a bus to catch, but he is leaving his laptop open on the desk because he fears that quitting Slack will cancel the work.

He can shut the laptop. Claude Tag, which is Claude working in a Slack workspace, runs its tasks in the cloud, so Claude keeps working after a user closes Slack. The job doesn't depend on Luis keeping the app open. Claude posts the result in the thread where he gave it the task, and he can read it there the next time he opens Slack. If he wants changes, a reply in that thread reaches Claude without another `@Claude` mention.